Web search / fetch accepts two kinds of input from Claude on the Claude API: a query or a URL. It is used for information past Claude's training cutoff, such as news, current events or recent docs, and for the content of one specific URL. Anthropic executes the request server-side, and the results that come back include citations.